A command that fails inside Claude Code's Bash sandbox may run again outside it, sometimes without your seeing a prompt. That can happen when an allow rule matches, when auto mode's classifier (which reviews Claude's actions) approves, or when `bypassPermissions` mode is active. Under the Manual permission mode, Claude Code prompts you, with **unsandboxed** in the title when you work in a terminal. This default behavior is the unsandboxed retry, and strict sandbox mode turns it off.